Microsoft Purview sensitivity label blocking is an Enterprise plan feature that lets an organization block specific labels in Claude. It applies to Claude for PowerPoint, the add-in that brings Claude into PowerPoint, in two ways. Claude does not work with a presentation that has a blocked label, and it does not upload an attached file that has one. Both restrictions hold while the organization has blocking turned on.